Two colleagues avoid the terminal and do their coding in the **Code** tab of the Claude Desktop app. Both want those sessions to go through the company's Azure-hosted model service, and they wonder whether the environment-variable instructions they found apply to them.

Those instructions are for the Claude Code CLI. To use Microsoft Foundry in the **Code** tab of Claude Desktop, the app itself has to be configured, and who does that depends on who installed it. The data analyst received Claude Desktop from her organization, so she asks her administrator to configure it for Microsoft Foundry. The contractor installs the app himself, so he follows the single-machine setup steps and enters the connection and model values for Microsoft Foundry on his own.